If the export from the MES (manufacturing execution system) never arrived, there is nothing to compare against it, and reporting mismatches of the kind an MES file would produce would be an invention. In a run fed solely by live connectors, joining and mismatch classification are therefore limited to keys present on both sides of a connector. Claude receives this limit from the `data-consolidate` skill in Anthropic's Claude for Manufacturing plugin.